Document Control Assessment is step 6 in the workflow of the sox-testing skill, part of the finance plugin in Anthropic's knowledge-work-plugins repository. At this step Claude is told to classify any control deficiencies identified during SOX testing. The skill names three categories for the classification: Deficiency, Significant Deficiency and Material Weakness. It defines a significant deficiency as less severe than a material weakness. The skill does not provide audit or legal advice, and all its assessments should be reviewed by qualified financial professionals before use in audit documentation.